An architect joins client reviews through her firm's web portal on a Mac, and she cannot find any button to show her floor plans. The portal's developer embedded meetings with the Zoom Meeting SDK Web in Client View, and the architect uses Safari.

The missing option has a version requirement behind it. In Client View, screen sharing on Safari requires Safari 17+ with macOS Sonoma. If her browser or operating system is older, the screen share option does not appear.

The troubleshooting guide in the partner-built Zoom plugin offers two ways around it. The developer can switch the portal to Component View, the SDK's other embedding mode, which works with earlier Safari versions. Or the firm can instruct users like her to open the portal in Chrome or Edge.